**A friendly pilot customer wants to connect their Claude organization today, but our OAuth app hasn't gone live. Can I just send them the link?**

The link alone won't be enough. While a Linked billing app (a beta feature of Claude Platform OAuth that lets a customer's Claude organization pay for your Claude API requests) is not yet live, the only people who can link it are those on the app's **Test users** list. That list holds Claude email addresses, so add the address that the person uses for Claude. Anyone whose address is missing can't link the app until it's live. For your first run, the intended route is a test customer: a second Claude organization of your own, with an Admin or Billing user approving.